Advolve's choice of Claude for its advertising automation platform centered on five qualities, according to Anthropic's case study, which names no specific model version. They were advanced code generation for complex technical implementations, consistent reliability with lower hallucination rates, superior performance in technical validation tasks, comprehensive documentation and implementation support, and sophisticated orchestration of workflows across multiple platforms.